`message._request_id` holds the value of the `request-id` header from a Claude API response, a string such as `req_018EeWyXxfu5pfWkrYcMdjWG`. All response objects in the Anthropic Python SDK expose it. The underscore at the start of the name does not make it private; the property is public. Log it when reporting failures to Anthropic.

```python
message = client.messages.create(
    model="claude-opus-5-6",
    max_tokens=1024,
    messages=[{"role": "user", "content": "Hello"}],
)
print(message._request_id)  # req_018EeWyXxfu5pfWkrYcMdjWG
```